**The `mcp_servers` list of a Bedrock agent**

`mcp_servers` is the list of MCP (Model Context Protocol) server entries on a Claude Managed Agents agent. In the example response of the beta Archive Agent endpoint on Amazon Bedrock, it holds a single entry with a `gateway_arn`, a `name` and the type `aws_agentcore_gateway`:

```json
"mcp_servers": [
  {
    "gateway_arn": "arn:aws:bedrock-agentcore:us-east-1:111122223333:gateway/example-gateway-a1b2c3d4e5",
    "name": "example-mcp",
    "type": "aws_agentcore_gateway"
  }
]
```

The ARN and the name `example-mcp` are sample values.